A procurement analyst named Tomás is filling in a vendor summary before his company adopts Claude Enterprise and the Claude API. One row asks a simple question: does the vendor train its models on what employees type and receive?

The default answer is no. Anthropic doesn't train its models on data generated through its commercial products, such as Claude Enterprise and the Claude API. Anthropic's Privacy Center describes its privacy commitments and data handling in more detail.

Tomás should also note an opt-in route. Through the Development Partner Program, an eligible organization can voluntarily allow Anthropic to use its Claude Code sessions to improve Anthropic's services, including model training. That sharing is the organization's own choice, and accounts on a zero data retention agreement are not eligible for it.